Nobody at the museum audio-guide company remembers touching the Amazon S3 bucket, yet a Claude workspace rejects it on save, although it passed its test last month.

For customer-owned storage in Enterprise Frontier Safeguards (EFS, beta), Anthropic repeats the **Test setup** checks when you first save a workspace with the bucket. The team should look for a change since the test in four places: a bucket setting, the bucket's KMS key, an IAM role, or an AWS organization policy. The other possible reason is that another Anthropic organization has used part of the setup or, when the roles have fixed names, the same AWS account.

Repair whatever the failed checks point to, and save the workspace again. If the cause stays unclear, contact your Anthropic account team. A lone failed check beginning "Another organization's External Storage" is the exception, and its remedy depends on which storage setting shows the error.